**Q: I'm new to the Python Agent SDK. If a dynamic workflow runs "in the background," does my script go silent until everything finishes? I'd hate to stare at a blank terminal wondering whether it hung.**

A: You won't be left without output. A dynamic workflow is a JavaScript orchestration script that Claude writes and the Claude Code runtime executes to coordinate many subagents. While it runs in the background, your `query()` stream stays live, and progress events flow back through it as the agents work. Keep iterating the stream and print what arrives:

```python
async for msg in query(prompt=prompt, options=options):
    if isinstance(msg, TaskProgressMessage):
        print(msg.usage.get("tool_uses", 0), "agent tool calls so far")
```

This needs `claude-agent-sdk` 0.2.90 or later, which bundles a compatible Claude Code CLI (v2.1.154+).